A dashboard that reproduces all six Claude Console statuses for your own Amazon S3 bucket in the Enterprise Frontier Safeguards beta needs three fields of the Admin API `status` object. To show **Deleting**, look for `removal_started` set to `true` on a bucket of type `draining`. To show **Failed last check**, look for `healthy` set to `false` when the type is `available` or `active`. The remaining four labels come straight from `status.type`: `pending_configuration` is **Needs setup**, `available` is **Ready**, `active` is **Active**, and `draining` is **Draining**.